`/oc-status` is not limited to its weekly rhythm. The skill, which drafts status-request emails to outside counsel as part of the litigation-legal plugin in Anthropic's claude-for-legal repository, can be invoked ad hoc at any time. Adding the `--slug` flag narrows the run to a single matter, identified by its slug:

```
/oc-status
/oc-status --slug=foo
```

The first form is a regular on-demand run, and the second drafts a request for the matter `foo` only.